**What can the right-hand side of a `renames` entry point to? I'm getting "chain does not resolve".**

In a Claude Code `marketplace.json`, `renames` is a map keyed by old names, and each target has three valid forms: the name of an entry in `plugins[]`, another key in `renames`, or `null`. Pointing at another key builds a chain, such as `old-lint` to `mid-lint` to `new-lint`, and that chain has to resolve.

When it doesn't, `claude plugin validate` gives this Error on `renames.<old>`:

```
chain does not resolve (<reason>) — target must be a name in plugins[], a key in renames, or null
```

A target that isn't a valid plugin name has its own Error, `target "x" is not a valid plugin name (PluginIdSchema)`.